**What comes back from Update RBAC Group, and is it beta?**

*After I rename a group, do I just get an empty OK? Also, is this a beta endpoint?*

You get an object back. The Claude API's Update RBAC Group endpoint (`POST /v1/organizations/rbac_groups/{rbac_group_id}`) returns a `BetaRBACGroup` object that represents the group. The endpoint sits under the beta organization API in the Claude API reference. In the example HTTP 200 response, the object's `name` shows the value that was sent in the request, `"Engineering"`. Use of the endpoint is limited to Claude Enterprise organizations, and groups provisioned by an identity provider (source type `"scim"`) cannot be modified via the API.